**Q: We're catching up on several skipped Go SDK releases. What was in 2.15.0? I heard it was only something for Google Cloud projects.**

A: It covered more than that. Version 2.15.0 of the Anthropic Go SDK (anthropic-sdk-go), released on 2026-11-24, had three features. It added Google-managed data controls for Google Cloud projects, which is the part you heard about. It added Google-managed data controls for user profiles as well. The third feature was support for compliance review, covering cases, notices and items. A later release, version 2.20.0 (2026-12-09), followed up by naming the compliance review case action refusal.